Chain of thought (CoT) prompting involves requesting step-by-step reasoning from the model before it gives its answer. That is the description in Anthropic's article "Best practices for prompt engineering for 2026," which groups CoT with the advanced prompt engineering techniques. According to the article, the technique helps with complex analytical tasks that benefit from structured thinking.